A translator has a zip file of her Claude Desktop data, exported from her old computer and now copied to the new one. She wonders how to get the chats back into the app.

Claude Desktop on Claude for Government reads the zip file through its import dialog. On the new computer, which needs version 6.6395.0 or later, the same operating system and the same tenant (the agency's Claude for Government deployment):

1. Open **Settings**, then **Import & export**.
2. Select **Import**, then **Choose file**.
3. Pick the zip file, select **Continue**, then select **Import**.
4. Claude Desktop asks whether the file is your own export. If you made the file yourself, select **Import as my own**.
5. When the dialog reports what came over, select **Done**.

Chats then appear in the sidebar, and projects under **Projects**.